The **User ID** of a provider link, for a Keycloak user that represents a self-hosted Claude Managed Agents agent, equals the `sub` of that agent's workload authorization grant. It is the deployment's issuer URL with `https` changed to `wimse`, followed by `/issuers/default/agent/` and the agent ID. For an example issuer URL of `https://agents.example.com`, the value looks like this:

```
wimse://agents.example.com/issuers/default/agent/<agent ID>
```

A tenant ID, when the operator supplies one for the agent, takes the position of `default`.